**One of our customers isn't eligible for Enterprise Frontier Safeguards. We're an EFS platform on Amazon Bedrock, so does their data land in our bucket by default, and do we end up reviewing their cases?**

No on both counts. When an end customer, one of the customers to whom you serve Claude through Bedrock, is not eligible for Enterprise Frontier Safeguards (EFS), their data is stored in Amazon's storage and Amazon reviews the Safety Cases. The choice of who holds the S3 bucket and KMS key, you or the customer, applies to eligible end customers. Leave EFS off for this customer, since it should be on only for the Bedrock projects of eligible end customers.